A GL Reconciler session, in the managed-agent template from Anthropic's anthropics/financial-services repository, is driven by steering events, the messages that start and direct the agent's work. The opening event supplies a trade date and a list of asset classes. Follow-up events can ask the agent to re-trace a single break, that is, one mismatch between the general ledger and the subledger. Sample events are kept in the template's `steering-examples.json` file.